**Did the nightly job keep going or stop?**

Wei's scheduled script resumes a Claude Code conversation with `claude -p` each night. The session originally ran in a git worktree, a separate working directory that isolates its file edits. Some mornings the log contains a line about the worktree, and Wei has been guessing from the surrounding output whether any work happened.

The prefix of the message answers it. In non-interactive `-p` runs and in the Agent SDK, a resume that can't return to its worktree goes one of two ways:

* `Notice:` printed on stderr: the session continues, but without worktree isolation.
* `Error:`: Claude Code refuses the resume and stops.

Wei therefore captures stderr in the job's log and checks the prefix. After a `Notice:`, the run went ahead outside its isolated checkout, so he reviews where its edits landed. After an `Error:`, the resume didn't proceed and he reads the text for the reason.